A junior product manager has just installed a course-finding plugin and is staring at an empty chat box, unsure whether it needs a special command to start.

With Learn with Coursera, from the Claude plugin marketplace, she simply says what she wants to learn in natural language. The plugin activates automatically when it detects a learning goal. Its listing suggests prompts such as these:

- "Teach me SQL for product management"
- "I want to get better at negotiation"
- "Help me prepare for a cloud certification"

The first example matches her situation closely, as it names both a subject and a role. Once active, the plugin asks three quick questions about topic, familiarity and preferred format, then searches Coursera's catalog. She should confirm that the Coursera connector is enabled, because catalog search and content delivery require it.